Moving a research project to the right on a chart means raising its chance of working, when the X-axis measures likelihood of success and the Y-axis measures impact if successful. Systematic risk analysis is one way to make that move, and it is the focus of the Risk Assessment and Assumption Analysis skill in the Bio-Research plugin from Anthropic. That skill works on the X-axis and calls the two-axis evaluation the most important concept in problem choice.